The placeholder `~~product analytics` stands for a product analytics connector in the `/research-synthesis` skill of Anthropic's Design plugin (repository anthropics/knowledge-work-plugins). When that connector is connected, the skill instructs Claude to validate qualitative findings with usage data and behavioral metrics. It also tells Claude to quantify the impact of the pain points that were identified.